Subtitle files at a film localization shop are cut into chunks with an old rule of thumb: so many lines equal so many tokens. Once the pipeline pointed at Claude Sonnet 5, chunks that used to pass the shop's own token ceiling began tripping it, although the scripts were no longer than before.

The cause is the tokenizer, the component that splits text into the tokens a model counts. Claude Sonnet 5 (`claude-sonnet-5`), launched on June 30, 2026, used a new one that produced approximately 30% more tokens for the same text. A chunk that once counted 10,000 tokens could land near 13,000.

That percentage was an approximation, and the exact increase depended on the content and the shape of the workload. The shop should measure real subtitle files on Claude Sonnet 5, then reset its lines-per-chunk rule and ceiling from those results rather than multiplying everything by 1.3.